An infrastructure engineer wants hostnames handled by her company's proxy, so she put `CLAUDE_CODE_PROXY_RESOLVES_HOSTS` in a Claude Code settings file. Her sessions run in an environment where the host manages the network, and after an update the settings entry stopped taking effect.

Claude Code 2.1.319 (November 6, 2026) changed this variable so that settings files can no longer set it where the host manages the network. In that situation it has to be set in the process environment, meaning the environment variables of the process that runs Claude Code.

She takes the value out of the settings file and sets `CLAUDE_CODE_PROXY_RESOLVES_HOSTS` in whatever launches the process, such as her start script. The restriction was stated for host-managed networks specifically.